You called off the deletion in time, yet the bucket's encryption key still isn't working. That result is expected for an Amazon S3 bucket used as customer-owned storage in the Enterprise Frontier Safeguards (EFS) beta, because AWS doesn't switch the key back on for you. The missing second step is to enable the KMS key. The first step, canceling, has a deadline: the end of the chosen waiting period of 7 to 30 days. Past that point AWS KMS deletes the key, and nobody can read what it encrypted.